`fallbacks` is the server-side parameter for refusal fallback on the Claude API. It is the counterpart to the client-side approach, in which the application registers middleware in its SDK client. Programs that demonstrate the parameter in exact per-language syntax are in the `examples/` directory of Anthropic's Python, TypeScript, Java, Go, Ruby, C# and PHP SDK repositories. The Rust SDK repository has no such program.